Narrowing API activity down to a particular hour or minute is done by clicking into the bars of a bar chart in the Claude Console. The same report separates usage by model and by API key as well as by date/time, so it can show which key or model was active in a given period. That report is the Usage page at platform.claude.com/usage, open to the Developer, Billing, and Admin roles.